An advisor reviewing an alternative-investments brief may want to view the material a citation points to. Claude handles this as the advisor's request and not as a platform read, and it adds nothing to the brief. Claude looks for a folder named for the platform and, if one exists, reads all its files and follows their instructions on showing a cited source. Lacking the folder or such instructions, it says it can't open the item and supplies the brief's citation and link. The /alts-brief skill in Anthropic's Claude for Financial Advisors plugin locates these folders under `${CLAUDE_PLUGIN_ROOT}/providers/`.